**Q: I'm new to this, so bear with me. If I get a review from the "What If the Detective Built This" plugin, does it only dig into evidence, or does it cover other things as well?**

It covers more than the evidence, according to the plugin's listing in the Claude marketplace. Three further elements are named there. One is "plain means you can inspect and undo instead of a black box," a black box being something whose workings you cannot see. Another is one small prepared check for each known threat. The last is the standing rules, meaning those already in force, which are held even under a deadline. These appear in the listing next to the rebuilt evidence chain and the checks on parties that could cause or hide a problem.